# Questions and Answers: MCP Messages and Their Order

The Model Context Protocol (MCP) lets an application server give Claude access to tools. An MCP server provides the tools, and an MCP client in the application server communicates with it.

**What do the client and the MCP server say to each other?**
After they connect, they exchange message types that the MCP specification defines. The ones developers handle most are the pairs `ListToolsRequest`/`ListToolsResult` and `CallToolRequest`/`CallToolResult`.

**How does an application find out what an MCP server can do?**
Its MCP client sends a `ListToolsRequest`. The MCP server answers with a `ListToolsResult`, a complete list of the tools it provides.

**Over what channel do the client and server usually communicate?**
Standard input/output is the usual one, since the most common setup places the MCP client and MCP server on the same machine.

**Is standard input/output required?**
No. HTTP, WebSockets and various other network protocols can also connect an MCP client with an MCP server.

**Where do the MCP messages fall in a full exchange with Claude?**
Tool listing comes before the first call to Claude, and the tool call comes between the first call and the follow-up. The user's question reaches the application server, which obtains tools through `ListToolsRequest` and `ListToolsResult`. The query and the tools then go to Claude. When Claude replies with a tool use request, the MCP client sends a `CallToolRequest`, the MCP server calls the external service such as GitHub, and a `CallToolResult` comes back. The application server sends that tool result to Claude, and Claude's final response is returned through the application server to the user.